**Session `list_cost` versus per-thread `list_cost`**

The session-level `list_cost` is the figure a Claude Managed Agents (beta) budget is enforced against; list cost means consumption priced at public list rates. A thread retrieval response also has `list_cost` and `active_seconds` in the thread's own `usage`, priced for that thread. Two things separate those values from the session total: they leave out the session's running-time cost, and each is rounded independently. Summing them therefore doesn't give the session's `list_cost` exactly.